**Which field identifies the uploader of a plugin?**

*Three teams publish through the Plugins API on Claude Platform, each with its own key. After a dropped connection I see a new version. Ours or theirs?*

Look at `created_by`. A plugin or a version is yours if its `created_by` is an `api_actor` carrying your key's `api_key_id`. To learn that ID, read it on an earlier upload that you made with the same key, then compare it with the ID on the new version.

If you cannot find the ID, or several runs share your team's key, also compare the version's `release_notes` with what you uploaded. These checks are reads, so the key needs a read scope as well as `write:plugins`.